Finding out where an application's Claude API spend goes, and receiving cost-lever proposals as single changes rather than all at once, takes one command in Claude Code. The skill behind it holds up-to-date Claude API documentation and can make the edits in your codebase. That skill is `/claude-api`, and the profiling command is:

```
/claude-api cost-optimize
```